An administrator who wants to read how an organization's Compliance Settings are currently set can fetch them from the Claude API with a single GET request. Those settings report whether the Compliance API is turned on for the organization. The path to request is `/v1/organizations/compliance_settings`, and the operation is named Get Compliance Settings. It belongs to the beta group of organization endpoints in the Claude API reference.